While tracking down a problem on a build server, a systems administrator wants to know which copy of the ripgrep search tool the Claude Code sandbox is running. He checks the user and managed settings and finds no entry about it.

The relevant key is `sandbox.ripgrep`, which can point the sandbox at a custom `rg` binary and is unset by default. While it is unset, the sandbox uses the same ripgrep binary as Claude Code itself. That is the bundled binary unless `USE_BUILTIN_RIPGREP` is set to `0`.

His check therefore has two steps. With `sandbox.ripgrep` absent, he looks at `USE_BUILTIN_RIPGREP`. If it isn't `0`, the sandbox runs the bundled ripgrep. If it is `0`, Claude Code isn't using the bundled one, and the sandbox follows Claude Code in that.